A log-analysis agent at a game studio runs for hours, pulling in one large tool output after another until the conversation barely fits. The developer already has it saving findings to files and wants to know what else can keep the conversation manageable.

Those files come from the memory tool on Claude Platform, which persists information across conversations under `/memories`. Two features pair with it for long-running conversations, and they work differently. Context editing clears specific tool results, on the client. Compaction runs on the server and automatically summarizes the whole conversation as it approaches the context window limit. If the trouble is particular bulky log dumps, context editing targets those results. If the conversation as a whole is nearing the limit, compaction condenses it. In either pairing, what Claude recorded in memory files can be read back on demand.